**Does this application need an update for returned thinking?**

Two quick questions can rule out any work. First, does the application call a Claude model with preserved thinking, such as Claude Fable 5.2? If it calls none, no change is needed. Second, is the conversation history managed by Claude Managed Agents, Claude Code, or claude.ai? If so, again nothing needs changing. Either answer alone is enough to leave the code as it is under the prefix check, the comparison Claude Platform makes of the content preceding each thinking block that a request sends back.